**The `while True` at the heart of an invoice matcher**

An accounting tool pairs supplier invoices with purchase orders. Its Python core asks Claude for a response, executes whatever tools Claude requests, adds the outputs to a list and asks again. The developer spends more time on that cycle than on matching rules.

An agent built this way, by calling `client.messages.create()` (`POST /v1/messages`) in a loop, is a direct candidate for Claude Managed Agents, which is in beta (header `managed-agents-2026-04-01`). It replaces most of that loop code. A session stores the history server-side, built-in tools run automatically in the session's sandbox, and a `session.status_idle` event says when the agent has nothing more to do.

Some client code remains: the invoice tool still sends and receives events, and it runs custom tools when `agent.custom_tool_use` events arrive. Amazon Bedrock users should note that parts of the standard migration guidance don't apply there as written.